A car rental company is starting a new agent service on AWS, and two engineers disagree over which Amazon Bedrock API to call. The agent will have about 300 functions for reservations, damage reports and pricing, and it must find them on demand.

That requirement settles the debate if the service uses bedrock-runtime. There, Claude's tool search tool is available through the InvokeModel API and not through the Converse API. Its availability on bedrock-runtime is stable.

So the team builds on InvokeModel. The request's `tools` array carries a search entry:

```json
{"type": "tool_search_tool_regex_20251119", "name": "tool_search_tool_regex"}
```

It also carries all 300 definitions, with `defer_loading: true` on those that should stay out of context until Claude discovers them. The search entry stays non-deferred. The model must be Claude 4.5 or later, which holds for the BM25 variant, `tool_search_tool_bm25_20251119`, as well.